A freelance developer has cloned anthropics/anthropic-sdk-rust, Anthropic's Rust library for the Claude API, and wants to add a convenience method to an existing type. First he needs to know which files people write themselves.

The repository's CLAUDE.md lists the hand-written parts:

- `src/helpers/`
- `src/platforms/`
- `src/credentials/`, except `cache`
- the `custom` modules of `src/dispatch`, `src/error` and `src/telemetry`
- `src/lib.md`
- `examples/`
- `README.md`

The repository's own rules cover all of these hand-written parts of the crate. For his convenience method, CLAUDE.md describes the pattern of a helper: hand-written code that adds methods to a generated type from its own file, in an `impl` block. He therefore writes the method in the helper's file, inside an `impl` block for the generated type, and the type's generated definition stays where it is.